**Q: I assumed the Navan plugin for Claude was purely an expense-reporting thing. Travel isn't part of it, right?**

That's mistaken. The Navan plugin's listing in the Claude marketplace opens its description with travel: "Book and manage travel, query and analyze transactions, reimbursements, cards, receipts, policies, bookings, and more." So, by the listing's own account, users can both book travel and manage it, and bookings are among the data they can query and analyze.

The expense side is there as well. Transactions, reimbursements, cards, receipts and policies all appear as subjects for queries and analysis, and the phrase "and more" indicates that the list is not meant to be complete. The description closes with "All via Claude."